**Worked example: matching needs to releases of anthropic-java-aws**

A team that builds with the Anthropic Java SDK is reviewing `anthropic-java-aws`, a module of that SDK, and three engineers each ask when a particular change arrived. Two releases from spring 2026 answer all of their questions.

| Need | Release that delivered it | Date | Changelog label |
|---|---|---|---|
| Advisor tool (beta) | 0.2.0 | 2026-04-09 | api |
| AWS client for Claude Platform on AWS | 0.3.0 | 2026-05-11 | aws |
| Improved logging | 0.3.0 | 2026-05-11 | client |

The first engineer wants to try the advisor tool from Java. Support for it came with version 0.2.0 on April 9, 2026. That release added the tool as a beta feature, so the team's notes should record it as beta at that date.

The second engineer is interested in what the client logs. The relevant release is 0.3.0 from May 11, 2026, which improved client logging. Version 0.2.0 listed no logging change.

A third colleague asks which release first allows the team to work with a client for Claude Platform on AWS. That answer is also 0.3.0, which added the AWS client alongside the logging work.

Putting the answers together, the advisor tool traces to the earlier release, while both the logging improvement and the Claude Platform on AWS client trace to the later one.